The maintainer of an open-source date-parsing library wants an agent to check each patch against several Python releases, and has started scripting interpreter downloads to do it. In a Claude Managed Agents (beta) cloud sandbox, meaning the Linux container behind a `cloud` environment, those downloads are unnecessary for four versions: Python 3.10, 3.11, 3.12 and 3.13 are all pre-installed.

Plain `python3` runs the default, which is 3.11. Every other version has its own command:

```bash
python3 check_dates.py      # default, Python 3.11
python3.12 check_dates.py   # Python 3.12
```

For dependencies, pip, uv and Poetry are all present, so the project can keep whichever of these package managers it already uses. Common libraries such as pandas come installed for the default interpreter only.